Holding a list of IDs for the PDF safety checklists Claude produced, a climbing gym's developer still has an empty folder on the front-desk computer. She needs the actual documents on disk under sensible names.

The Files API is the required route for files generated by Agent Skills through the Claude Messages API. In the Python SDK, `client.files.download(file_id=file_id)` fetches the content, and the object it returns has a `write_to_file(...)` method that saves it. The name comes from a separate call, `client.files.retrieve_metadata(file_id=file_id)`, whose result has a `filename`.

```python
client = anthropic.Anthropic()

for file_id in file_ids:
    file_metadata = client.files.retrieve_metadata(file_id=file_id)
    file_content = client.files.download(file_id=file_id)
    file_content.write_to_file(file_metadata.filename)
    print(f"Downloaded: {file_metadata.filename}")
```

Here `file_ids` holds the `file_id` values taken from the response's code-execution tool result blocks, one per checklist.